The entity-compliance tracker in Anthropic's corporate-legal plugin computes deadlines against the state or country of formation or qualification recorded for each entity. Its output may not apply as written if an entity's actual footprint differs from what the plugin's `CLAUDE.md` practice profile records. The skill names four such cases: undisclosed foreign qualification, dissolved entities, jurisdictional re-domestication, and international filings managed by a local agent. In those situations it advises confirming with the registered agent or local counsel for that jurisdiction.